A backend engineer hosts a remote MCP server that requires sign-in. Looking through his records, he finds OAuth client registrations from teammates who had the server configured in Claude Code but never signed in to it, and he has been deleting them by hand.

Updating those teammates' Claude Code addresses the cause. Version 2.1.265, released September 8, 2026, improved the handling of remote MCP servers that need sign-in: Claude Code stopped registering an OAuth client with such a server until the user actually authenticates. Having the server configured is therefore not enough to trigger a registration on 2.1.265 or later, and the registration waits for the sign-in. Teammates can check their installed version with `claude --version`.